**"Couldn't start the session — Claude doesn't have GitHub access to this project's repository"**

This message belongs to Claude Code Projects, in public beta on Pro, Max, Ultra, Team, and Enterprise plans. It's reported before a thread (the session Claude starts for a task) begins. Three conditions involving the Claude GitHub App trigger it: the app isn't installed on that repository, the app is suspended, or the app isn't linked to the GitHub account you connected.